**Keeping a live view active while Claude Sonnet 5.5 works through many tools**

Users who follow a long agentic turn in real time can see nothing for a while if the client draws only `text` blocks. The client-side fix is to also draw each `thinking` block that contains text. On the request side, adaptive thinking on Claude Sonnet 5.5 needs two things before those blocks hold summaries: the `thinking-display-updates-2026-08-18` beta in the `anthropic-beta` header, and the `thinking` field `display` set to `"updates"`. Ruby spells that field `display_`, while C# and Go spell it `Display`.